An office manager with a terminal open and no wish to write a program needs to remove one employee's personal spending cap in the firm's Claude Enterprise organization. A single curl command against the Claude API's beta Delete Spend Limit endpoint does it. With the limit's ID in `SPEND_LIMIT_ID` and the API key in `ANTHROPIC_API_KEY`, she runs:

```bash
curl https://api.anthropic.com/v1/organizations/spend_limits/$SPEND_LIMIT_ID \
    -X DELETE \
    -H 'anthropic-version: 2026-10-21' \
    -H "Authorization: Bearer $ANTHROPIC_API_KEY"
```

The `-X DELETE` flag sets the HTTP method, and the key travels as a Bearer token in the `Authorization` header. The `anthropic-version` header is optional. In Claude Enterprise the command deletes a per-user override only, and the employee falls back to any inherited limit at that period. In a Claude Console organization the same command deletes organization or workspace limits, in early access preview, but not `usage_tier`.